**Briefing: what null means in `web_fetch.url_sources`**

*Subject.* This briefing covers the `anthropic_beta_bedrock_agent` data source of the Anthropic Terraform provider, which reads a Managed Agents agent on Amazon Bedrock.

*Main point.* A null value among the web_fetch tool's URL sources is permissive. It means that the attribute was not set, and an unset attribute allows the URLs from that source.

*Background.* The read-only block `tools.agent_toolset_20260401.configs.web_fetch.url_sources` records where the URLs that web_fetch may fetch can come from. It divides those origins among three nested attributes: `client_tool_results`, `server_tool_results` and `user_input`.

*The three attributes.*

- `client_tool_results` deals with custom tools. It says which custom tools' results contribute fetchable URLs. Left unset, it is null, and every custom tool's results are allowed.
- `server_tool_results` deals with two named tools, web_search and web_fetch. It says which of their results contribute URLs that may be fetched. Its unset value is null, which allows the results of both tools.
- `user_input` deals with what users write. It says whether URLs in the text of user messages may be fetched. When nobody has set it, the value is null and those URLs are allowed.

*The parent block.* The same convention holds one level up. The `url_sources` block is always in the object form, and it is null when not set, which allows every source.

*Consequence for reviewers.* Someone who sees null in any of these places should read it as "no restriction from this attribute", and should not mistake it for a source that has been switched off.